Priya maintains a Python script that pulls staff spending caps into a finance dashboard. When a call fails, her code searches the raw response text for words like "not supported", and she wants something sturdier to branch on.

The script calls List Effective Spend Limits (`GET /v1/organizations/spend_limits/effective`), a beta Claude API endpoint supported for Claude Enterprise organizations only. Its endpoint-specific error code is in the response body as the value of `error.details.error_code`, so she can read that nested field and compare it exactly:

```python
def error_code(body):
    details = body.get("error", {}).get("details") or {}
    return details.get("error_code")

if error_code(body) == "organization_type_not_supported":
    print("Claude Enterprise organizations only")
```

The code `organization_type_not_supported` arrives with HTTP status 400. Because the endpoint can also return the Claude API's general HTTP errors, Priya keeps a fallback branch for any other failure.